**Q: Invoice extraction with structured outputs on Claude Sonnet 5.6. The `due_date` property below is the only thing that looks odd, and I'm getting a 400. What should it be?**

```json
{ "type": "string", "nullable": true }
```

The problem is `nullable`, which JSON Schema doesn't define. With structured outputs or strict tools, Claude Sonnet 5.6 returns a 400 error for most keywords that aren't part of JSON Schema. Express the same idea with `anyOf`, where one branch is your original schema and the other is the null type:

```json
{ "anyOf": [{ "type": "string" }, { "type": "null" }] }
```

Check the rest of the schema for other nonstandard keywords and remove those too. If a schema like this belongs to a tool, note that changing it in a running conversation counts as an edit to earlier turns.